# The Four 15-Point Criteria in the claude-md-improver Rubric, Compared

The claude-md-improver skill in the CLAUDE.md Management plugin (`anthropics/claude-plugins-official`) grades CLAUDE.md files with a rubric. Two of its criteria, Commands/Workflows and Architecture Clarity, have five levels: 20, 15, 10, 5 and 0. The remaining four have four levels, 15, 10, 5 and 0, and they are compared below.

| Criterion | 10 points | 5 points | 0 points |
|---|---|---|---|
| Non-Obvious Patterns | Some patterns documented | Minimal pattern documentation | No patterns or gotchas |
| Conciseness | Mostly concise, some padding | Verbose in places | Mostly filler or restates obvious code |
| Currency | Mostly current, minor staleness | Several outdated references | Severely outdated |
| Actionability | Mostly actionable | Some vague instructions | Vague or theoretical |

Each criterion defines its top score of 15 differently.

**Non-Obvious Patterns** rewards a file that captures gotchas and quirks. Known issues are documented, workarounds are explained, edge cases are noted, and unusual patterns come with a "Why we do it this way" explanation.

**Conciseness** rewards dense, valuable content. The file holds no filler or obvious information, every line adds value, and nothing repeats what code comments already say.

**Currency** rewards a match with the present codebase. The commands behave as the file says, its file references are accurate, and the tech stack it describes is current.

**Actionability** rewards executable instructions. A reader can copy and paste the commands, the steps are concrete, and the paths are real.